**The extra 256 KiB for MCP input schemas**

256 KiB is how much more of MCP (Model Context Protocol) tools' input schemas each model request can carry in self-hosted Claude Managed Agents 0.20.0. An input schema describes the arguments a tool accepts. The added content can raise what agents spend. It also uses context, and a request that overflows the context window ends the session. Enable only the MCP tools that an agent needs.